Comparing an industry's leading 5-10 companies side by side calls for a table whose columns are Company, Revenue, Growth, EBITDA Margin, Market Share and Key Differentiator, with EBITDA meaning earnings before interest, taxes, depreciation and amortization. A short write-up follows for each firm, describing the business in 2-3 sentences, its moat (lasting competitive advantage) and strategic positioning, and recent earnings, M&A or product launches. Price to earnings (P/E) and two enterprise value ratios, EV/EBITDA and EV/Revenue, supply the valuation snapshot. This is Step 3 of sector-overview, a skill in Anthropic's anthropics/financial-services repository.